`#inspector-v2-wg` on the MCP Discord is the primary communication channel of the Model Context Protocol (MCP) Inspector V2 Working Group, which builds the redesigned MCP inspector. Asynchronous discussion takes place in GitHub Discussions in the `modelcontextprotocol/inspector` repository. The group also posts quarterly updates, which go to the Working Group's GitHub Discussions category.